`screenshot` results that hold only an image do not deliver tab changes in the Claude API's browser use tool (`browser_toolset_20260801`). Without a `text` block, the API renders no `Tab Context` footer (its tab summary) and remembers nothing from that result's `browser_state` block. The context then waits for the next result with both text and the block. Adding a short text block beside the image gets the change through immediately:

```json
{ "type": "text", "text": "Screenshot captured." }
```

A block that reports a download event is the exception: the API adds the download lines as a text block, and the footer follows them.